The development cycle for a Model Context Protocol (MCP) server has two stages.

1. **Initial development**: use the MCP Inspector, an interactive, transport-agnostic testing UI, for basic testing. Implement the core functionality and add logging points.
2. **Integration testing**: test the server in your target MCP client, monitor the logs, and check error handling.

The Inspector handles basic tests in the first stage, and the target client takes over in the second.